Output quality is capped by the quality of the context supplied, and good context comes only after some rounds of iteration. Miro's Nicole Judson gave that reasoning when Anthropic asked about the right starting point for a team new to Claude Cowork. It led the Influencer Marketing Manager to a warning: the mistake is believing that a Cowork workflow can be set up once and then left alone, or as she put it, "thinking you can set it and forget it."